Pulling a customer name and a date out of invoice text from Python takes three ingredients: a Pydantic class that lists the fields, a user message that carries the text, and a call that sends both to the Claude API. The example below uses `claude-opus-5-6` with `max_tokens=4096`. This is the structured outputs feature, which makes the response follow a JSON schema. The Anthropic Python SDK method is `client.messages.parse()`, and the class itself goes in `output_format`.

```python
import anthropic
from pydantic import BaseModel


class Invoice(BaseModel):
    date: str
    customer_name: str


client = anthropic.Anthropic()
invoice_text = "Date: 2024-01-15\nCustomer: Acme Corp"

response = client.messages.parse(
    model="claude-opus-5-6",
    max_tokens=4096,
    output_format=Invoice,
    messages=[
        {"role": "user", "content": f"Extract invoice data from: {invoice_text}"}
    ],
)
```